**Turning off Quick Entry screenshots and file sharing on Macs**

*Q: Mac fleet, third-party deployment of Claude Desktop. How do I stop the Screen Recording and Accessibility requests from Quick Entry?*

Use the two macOS keys that Claude Desktop v3.6556.1 (2026-10-22) added for third-party deployments. Setting `quickEntryScreenshotsEnabled` to `false` turns off screenshots, along with the Screen Recording request. Setting `quickEntryFileSharingEnabled` to `false` turns off attaching the file that is open in another app, along with the Accessibility request.

Both keys reach beyond Quick Entry itself: they also apply to @-mentions of an app's window. To remove both of those permission requests from these two places, set both keys to `false`.